Each time a new AI model is released, Fatima reads the published score tables and still can't tell whether it will be any better at her protein annotation tasks. She ends up poking at it for an evening and going by feel.

Claude Academy's AI Fluency for Scientists (beta) recommends building a benchmark of your own. Its reasoning is that new models come out often, and their public scores say little about your particular work. The part of the course titled "Set benchmarks for the progress that matters to you" gives learners a repeatable way to measure whether AI is improving at the tasks they care about, and to decide in advance what they will do when it is. Fatima would finish with a five-task benchmark that tells her in minutes whether a new model is better at her work.